A `lapsed` attestation in Security posture on Claude Platform is one that ended automatically. The Compliance API Activity Feed records this as an `org_security_control_attestation_updated` activity with `action == "lapsed"`. The cause is a mismatch: the security control's check result, or its current value, differs from the one that the attestation was saved on. The value says nothing about the calendar, so it should not be read as a sign that the attestation's end date, `review_date`, has passed.